**Q: Newbie admin here. Our gateway tokens are short-lived and we hand them to Claude for PowerPoint through a bootstrap endpoint. Will people get kicked out mid-session when a token expires?**

The add-in is designed to renew the token first. When a Claude Office add-in (Excel, PowerPoint, Word, or Outlook) gets its LLM gateway configuration from a bootstrap endpoint, it keeps the token current with no user action. The bootstrap response declares an expiry, and about five minutes before that time the add-in calls the endpoint again and applies the returned token to the session that is already running. This applies only to configuration delivered by a bootstrap endpoint. A gateway token typed manually into the add-in UI doesn't refresh automatically.